**Q: I assumed a Claude Code cloud environment's setup script runs once and never again. Why did mine just run when I hadn't touched it?**

The first run isn't necessarily the last. After the setup script completes, Anthropic saves a filesystem snapshot, called the environment cache, and new cloud sessions reuse it. The script runs again whenever that cache needs rebuilding. That happens, for example, when you change the environment's setup script, when you change its allowed network hosts, or when the cache expires after roughly two days.

With an unchanged script, expiry or an edit to the allowed hosts could explain the rerun. Separately, a script containing `with-network-secrets` can run again in each new session, and setup that exceeds roughly five minutes isn't cached.